# Counting skills in a three-agent session: an arithmetic walkthrough

A planner, an analyst, and a writer share one multiagent session in Claude Managed Agents (beta, header `managed-agents-2026-04-01`). Each agent carries skills, which are reusable, file-based packages of workflows, context, and best practices that make a general-purpose agent a specialist.

| Agent | Skills attached | Entries |
| --- | --- | --- |
| Planner | `pdf`, custom skill A | 2 |
| Analyst | `xlsx`, `pdf`, custom skill A | 3 |
| Writer | `docx`, `pdf`, custom skill B | 3 |

**How many count toward the limit?** The three lists add up to eight entries, but the platform counts the deduplicated set across every agent in the session. That set is `pdf`, `xlsx`, `docx`, A, and B, which makes five. The `pdf` skill appears three times and counts once. The ceiling is 500 skills, and it belongs to the session as a whole, so three agents do not get 500 each.

**Is the remaining room free to fill?** It is not, for two reasons. First, each added skill takes a modest share of the session's context window, because it adds instructions and metadata that help the model use it. Second, the session's sandbox takes longer to start as more skills are mounted. If the planner has no spreadsheet work, `xlsx` stays off its list, since each agent should be created with only the skills its task needs.

**What happens once the session runs?** An agent uses a skill automatically when the skill is relevant to the task in front of it. This holds equally for pre-built skills such as `docx` and for custom skills such as B.